**My manager asked who changed our plugin setup last week. We manage plugins through the Claude Enterprise Plugins API. Where do I even start looking?**

Query your organization's Compliance API Activity Feed. Writes made through the Plugins API, such as uploads, served-version changes, deletions, and installation settings, are recorded there.

Each write is attributed to the API key that sent it. The actor is an `api_actor`, and it carries the key's ID, which begins with `apikey_`. Match that ID to your keys to tell which one made the change.

One gap matters when you read the history. If a write changed no field and no setting, the feed records nothing for it, so a request that repeated an existing value leaves no entry.